**Q: Which Google Cloud service actually gates access to Anthropic-managed Claude, and what happens when a caller isn't allowed in?**

The service is `claude.googleapis.com`. Claude Models on Google Cloud (Anthropic managed) uses Google Cloud IAM (Identity and Access Management) for access control, and every API route requires exactly one permission from that service. `GET /v1/models` requires `models.list`, for instance, and `POST /v1/messages/batches` requires `messageBatches.create`. When the caller doesn't hold the permission for the route it requested, Google Cloud returns an HTTP 403 error. Because the check is per route, the same caller can succeed on one request and get a 403 on the next. To fix that, find the permission for the failing route and grant a role that includes it.